**Curious how retention works: is a Claude Managed Agents session with a GitHub repo mounted ever ZDR-eligible, say if it's self-hosted?**

Only in one case. Claude Managed Agents, which is in beta, is not eligible for zero data retention (ZDR), and sessions that mount a GitHub repository fall under the same rule. The single exception is self-hosted Managed Agents under Legacy ZDR, so both parts of that condition have to apply: self-hosting and the Legacy ZDR arrangement. On the retention side, a session is a stateful resource. Its transcript persists until you delete it, so the record of the agent's work on your repository stays in place until you remove it yourself.